A 403 or a 404 received while registering an endpoint for webhooks is handled in two stages by platforms providing Enterprise Frontier Safeguards (EFS) to their customers. The Anthropic account team is the second stage, for errors that remain unexplained. The first stage is to compare the error against the organization webhook errors that Anthropic documents for Claude Platform.